Which file calls can stay out of the beta namespace in an application built on Claude Managed Agents (beta)? Sending a file up and fetching a file down both can: upload and download are available on `client.files`, as well as on `client.beta.files`. Listing the files of a single session is the exception. Its `scope_id` filter needs the `managed-agents-2026-04-01` header, passed as `betas: ["managed-agents-2026-04-01"]`, and passing that header is the only reason the list call is written on `client.beta.files`.